**Q: For our cost spreadsheet I added a row called "fee per page fetched" for Claude's web fetch tool. What number goes there?**

Zero, or you can remove the row. On the Claude API, the web fetch tool, which retrieves full webpages and PDFs for Claude, comes at no additional cost. Its expense shows up as standard token costs for whatever fetched content becomes part of the conversation context.

So the figure to estimate is the volume of tokens that your pages bring in. As a guide, an average 10 kB webpage uses about 2,500 tokens, and a 500 kB research paper PDF uses about 125,000. The tool's `max_content_tokens` parameter lets you set a limit so that an unexpectedly large document does not consume excessive tokens.